Does forwarding a Claude stream to a web page require a homemade encoder on the server and a matching parser on the client? In TypeScript it does not, because the SDK ships both sides. What it leaves out is any screening: an assistant that thinks and calls tools will have that thinking and those calls delivered to the browser along with everything else, so a server that must hide them sends only the text. The sending side is `stream.toReadableStream()`, and the receiving side is `MessageStream.fromReadableStream()`.

```typescript
// sends every event
return new Response(stream.toReadableStream());

// reads them in the browser
const incoming = MessageStream.fromReadableStream(res.body!);
```